How you deployed a Claude Enterprise MCP tunnel determines how to read its troubleshooting commands when a step gives no other rule. With Argo CD or `kubectl apply`, which includes Kustomize, fall back to the Helm instructions if none exist for your tool. With Docker Compose, work from the install's deployment directory. With Helm, expect `values.yaml` and one assumed name, which you replace everywhere if your install was named differently: `mcp-tunnel`.